**Does disconnecting a customer erase their profile?**

No. Ending a customer's connection in Linked billing, part of the Claude Platform OAuth beta, does not delete their user profile. What loses its use is the set of OAuth tokens for that connection: they no longer work, and you are free to remove them from wherever you keep secrets. In the Claude Console, the profile that remains carries the status **Unlinked**.